**`BetaManagedAgentsUserToolResultEvent`**

`BetaManagedAgentsUserToolResultEvent`, the user tool result event of Managed Agents (beta) in the Claude API, is sent by the client and provides the result of running a tool from the agent toolset. It has one firm condition: it is valid only on `self_hosted` environments. In those environments, sandbox-routed tools are executed by the client instead of the server, which is why the client is the party that supplies the result.